A freight broker is rewriting a Go service in Rust. The service administers Claude in the brokerage's Slack, and the developer who copied the client path from the Go code gets compile errors.

Those endpoints belong to the Claude Tag API, a beta for Claude Enterprise organizations only. The SDK exposes them under `client.beta.organization.claude_tag`, and several languages spell that path their own way:

| SDK language | Namespace |
| --- | --- |
| Go and C# | `client.Beta.Organization.ClaudeTag` |
| Rust | `client.beta().organization().claude_tag()` |
| Java | `client.beta().organization().claudeTag()` |
| TypeScript | `client.beta.organization.claudeTag` |
| PHP | `$client->beta->organization->claudeTag` |

For this port, Go's capitalized fields become Rust's chained method calls. Java snippets look close to Rust but differ at the end, with `claudeTag()` in place of `claude_tag()`. In any of these languages the SDK sends the `anthropic-version` and `anthropic-beta` headers, so the Rust service doesn't set them by hand.